**Q: I'm brand new to MCP and about to run the Ruby client from the "Build an MCP client" tutorial. What should I expect to see once it starts?**

Three things happen, in order. The Ruby client first connects to the Model Context Protocol (MCP) server whose script you named on the command line. Next, it lists the tools that this server makes available. Finally, it opens an interactive chat session in your terminal.

Inside that session you type queries at the `Query:` prompt, see the tool executions, and read the responses that Claude sends back. Typing `quit` ends the session. The chat needs `ANTHROPIC_API_KEY` to be set. Without the key, the client still connects to the server, but it then prints a message asking you to set the key and exits.